**"Or sign in with Claude.ai": moving a managed device to the Enterprise Admin Console**

**Or sign in with Claude.ai** is the option that starts the move of a Claude Desktop device to the Enterprise Admin Console when the device's managed profile (macOS configuration profile, Windows registry policy, or Linux managed settings file) sets an inference provider or bootstrap keys. The move requires Claude Desktop 2.37337.0 or later.

1. If the profile sets those keys, choose **Log out** from the account menu, then **Or sign in with Claude.ai**.
2. Sign in to the organization.
3. If asked **Which organization do you want to work in?**, choose the organization. Otherwise, restart the app when prompted.